**Pairing session transcript: an agent's progress panel**

Dana and Marco are building a travel-planning agent on the Messages API. The agent uses tools and extended thinking.

**Dana:** The panel sits blank for a while and then everything lands in one go. I want it to show movement.

**Marco:** Then we stream. The Messages API can send a response incrementally using server-sent events, so we handle output as it arrives and refresh the panel along the way.

**Dana:** I assumed streaming only covered the prose. Much of this agent's output is tool calls.

**Marco:** It covers more than prose. Alongside text deltas, a stream can carry deltas for tool use and for extended thinking. A delta is just one incremental piece. Our handler should expect all three kinds and decide what the panel does with each.

**Dana:** That fixes how it feels. I still don't know where the time goes.

**Marco:** Right, streaming improves perceived responsiveness. For the underlying wait we should measure. We already have Claude Code open, so type `/claude-api latency-optimize`.

**Dana:** Where does that command come from?

**Marco:** The Claude API skill provides it, and you run it inside Claude Code. It isn't a request parameter.

**Dana:** And it hands back timings?

**Marco:** Measuring is half of it. It measures the points where our application is waiting on the Claude API. It also tests changes that cut the wait while keeping output quality from dropping.

**Dana:** Which number do I watch for the panel?

**Marco:** Time to first token, or TTFT: the time from sending the prompt until the model generates the first token. It's particularly relevant once we stream.

**Dana:** So I'll write the handler for text, tool use and thinking deltas, and you run the command.